Rafael, a systems administrator at a media company, tried to destroy a bucket registration that his team no longer wanted Anthropic to use. The destroy failed, and Terraform kept the storage in its state. A colleague now asks whether they could attach it to another workspace after all.

The answer depends on `status.draining.removal_started`, a read-only boolean on the `anthropic_beta_external_storage` resource in the Anthropic Terraform provider. The API refuses to delete storage that is in use, but on `draining` storage a refused delete can still start a removal. Once a delete has started removing the storage, `removal_started` is true, and that can't be undone.

If Rafael finds it true, the storage can't be attached anymore. What remains is to finish the job: another delete, which in Terraform means running the destroy again, completes the removal.